**What work lands on our own team if EFS reaches us via a vendor's product? Trying to size this before we apply.**

Plan for two responsibilities when using Enterprise Frontier Safeguards (EFS, in beta) on Claude requests sent through a software vendor:

- **Bucket and key:** your company holds its own. The vendor assists with setting them up, but they stay with you.
- **Safety Cases:** your team reviews each one.

There is also a coverage gap to include in your planning: Enterprise Data Controls doesn't extend to requests that go through a vendor. And EFS applies to those requests only if Anthropic approves your company and the vendor supports EFS.